**How do I cap the number of thinking tokens on Claude Sonnet 5.5?**

*I want to give Claude maybe 2,000 tokens to reason with and no more. Where does that number go?*

There is no place for it. Claude Sonnet 5.5 has no thinking token budget, and the `budget_tokens` setting does not exist for this model. Thinking on Sonnet 5.5 is adaptive, meaning the model decides for each request how much to reason. Your control is the effort setting, passed as `output_config={"effort": ...}`, which trades thinking depth against latency and cost. In the Python SDK:

```python
response = client.messages.create(
    model="claude-sonnet-5-5",
    max_tokens=16000,
    thinking={"type": "adaptive"},
    output_config={"effort": "medium"},
    messages=messages,
)
```

The accepted values are `"low"`, `"medium"`, `"high"`, `"xhigh"` and `"max"`, and `"high"` is the default.